**Q: Where does Anthropic's Small Business plugin keep a business's country and currency?**

They live in the `## Business context` block, as three fields captured by the plugin's onboarding skill, `smb-onboard`. The format is defined in `skills/smb-onboard/reference/onboard-checklist.md`:

```
- **Country:** <ISO 3166 two-letter code, e.g. GB, AU, NZ, US, CA>
- **Currency:** <ISO 4217 code the business invoices in, e.g. GBP, AUD, USD>
- **Financial year end:** <day and month, e.g. 30 June, 31 March, 31 December>
```

Country is a two-letter ISO 3166 code. Currency is an ISO 4217 code, and specifically the one the business invoices in. The third field, the financial year end, is written as a day and a month, such as 30 June.